Coverage under a Claude API data handling arrangement is decided one feature at a time. An organization with legacy zero data retention (Legacy ZDR) is covered on the Messages API and the Token Counting API only for eligible features. An organization with HIPAA readiness, which safeguards protected health information, is likewise covered on `api.anthropic.com` only for eligible features. To learn which features count as eligible under either arrangement, a developer looks them up in the feature eligibility table.